**Is there a worked example of going from a recorded interview to follow-up questions with Claude?**

Yes. The Claude Cookbook has a Python notebook titled "Transcribe an audio file with Deepgram & use Anthropic to prepare interview questions!", published on April 10, 2024. Deepgram handles the speech-to-text part and saves its result as a JSON file, `transcript.json`. The notebook's final step opens that file, pulls out the transcript text, and passes it to Claude through the Anthropic Python SDK (the `anthropic` package). When the cell succeeds, it prints a list of suggested interview questions drawn from what was said in your original audio. Claude receives the written transcript in this workflow, and Deepgram is the service that processes the audio.